**Can I ramp Inference hooks up gradually? And if I sample 20%, is that 20% of conversations?**

You can ramp with **Requests inspected (%)**, under **Rollout** on the Inference hooks settings page in Claude Enterprise. It runs from 0 to 100, where 0 turns inspection off and 100 sends everything you chose to check to your AI security server.

Sampling isn't per conversation. Each request rolls once, and that result holds for its whole conversation turn, so one conversation may have some turns inspected and others not. Requests and files that fall outside the sample proceed without inspection. That holds even with failure handling set to **Block the request**.